**Any participant can switch on live speech-to-text in a Zoom Video SDK session on Linux, can't they?**

No. In the Zoom Video SDK for Linux, live transcription is started and stopped by the session host, because starting it needs host privilege. Participants get the transcription messages through callbacks instead. The host works through `IZoomVideoSDKLiveTranscriptionHelper`, obtained from `getLiveTranscriptionHelper()` on the SDK object, and tests `canStartLiveTranscription()` before it calls `startLiveTranscription()`. The Zoom plugin's video-sdk/linux skill writes it this way:

```cpp
IZoomVideoSDKLiveTranscriptionHelper* ltt = video_sdk_obj->getLiveTranscriptionHelper();

// Check if transcription can be started (host privilege required)
if (ltt->canStartLiveTranscription()) {
    ltt->startLiveTranscription();
}
```

In that example the check is used directly as the condition, with no comparison to an error code.